Eighty percent of human attention is on mobile, in the view of Ansh Nanda, who said this made building for mobile obvious. His co-founder Riley Brown observed that most owners of small and medium-sized businesses (SMBs) run their business on their phone, which makes it the most convenient place for them to build apps. The two are co-founders of Vibecode, where Nanda is CEO. Its mission, as Anthropic's case study describes it, is democratizing mobile app development for small business owners, creators, and entrepreneurs by meeting them where they already are.